Finding out how work shared with Claude is used and stored, whether it trains models, and which choices are available starts with a new chat at claude.ai. The user asks those questions and tells Claude to answer from one document only. People on Team or Enterprise plans should supply the agreement that covers their plan. For the exercise as written in AI Fluency for Scientists (beta) on Claude Academy, the document is Anthropic's privacy policy, passed to Claude as the link https://www.anthropic.com/legal/privacy.